# How Claude Code looks up a plugin name at install time

A plugin install in Claude Code begins with a lookup in a marketplace, a catalog that lists plugins. Claude Code holds a local copy of every registered catalog, so the result depends on whether that copy is refreshed first. Three forms of the command behave differently.

| Command | Refresh before the lookup |
| --- | --- |
| `claude plugin install <name>` in the shell | None; it searches the catalogs it already has |
| `/plugin install <name>` in a session | Only marketplaces that have auto-update on |
| `/plugin install <name>@<marketplace>` | The named marketplace |

The `@<marketplace>` suffix therefore does two jobs: it says where to look, and it makes Claude Code refresh that catalog before looking. This ordering dates from v2.1.232. Earlier versions refreshed the named marketplace only once the lookup had missed, and only if auto-update was enabled for it.

When a bare name matches nothing in any registered marketplace, the wording depends on where the command ran. In a session, `/plugin install <name>` gives `Plugin "<name>" not found in any marketplace`. In the shell, `claude plugin install <name>` reports `Plugin "<name>" not found in any configured marketplace`. The remedy for both is to name the marketplace:

```text
/plugin install <name>@<marketplace>
```

Someone who doesn't know which marketplace lists the plugin has two tools inside a session. `/plugin marketplace list` shows the marketplaces already added, and the **Discover** tab of the `/plugin` panel lets them browse for the plugin's name.